**Q: So with `executeAuthorizedChain` from the Zoom plugin, every error gets labeled with the step that failed?**

Only HTTP 403 responses get that label. `executeAuthorizedChain` is an example function in the Zoom plugin's authorization-patterns reference (anthropics/knowledge-work-plugins repository) that runs a list of Zoom API operations in sequence from your own backend. When a step receives a 403, the function throws a new error that contains the operation's name and the API's message. Any other error is rethrown unchanged, without the step name added.

```javascript
try {
  const result = await op.execute(accessToken, results);
  results.push({ name: op.name, success: true, data: result });
} catch (error) {
  if (error.response?.status === 403) {
    throw new Error(`Authorization failed at step "${op.name}": ${error.response.data.message}`);
  }
  throw error;
}
```